Stopping short of attaching the key is correct at the bucket-connection stage of setting up to offer Enterprise Frontier Safeguards (EFS) to customers on Claude Platform. A company with a customer-managed key, which is optional, goes as far as creating and validating it. The company's own bucket, meanwhile, is registered with no user profile ID in the request. Both settings belong to the Admin API method of connecting the bucket.